**Labeling a vault with custom key-value pairs**

A developer who wants to mark a Managed Agents vault with custom information, such as `"environment": "production"`, can include string key-value pairs when creating it. Vaults are the Claude API beta resource holding credentials that agents use in sessions. One vault takes up to 16 such pairs, each key can run to 64 characters, and each value can run to 512. The pairs go in the optional `metadata` map in the body of `POST /v1/vaults`.